**Q: Am I right that the small-business plugin's payroll-prep skill is deliberately cautious because paycheck errors hurt more than other bookkeeping mistakes?**

Yes. Anthropic's payroll-prep skill describes payroll as the finance workflow with the least room for error, and it draws the comparison directly. A wrong invoice gets corrected next week. A wrong paycheck is a person who cannot cover rent, and the skill calls it the fastest way for an owner to lose a crew. Everything in the skill is built around that asymmetry, under the principle "the machine assembles and checks, the owner decides." In practice the skill pulls and totals the hours and flags anomalies, while the owner approves the run line by line before money moves.